**Migration note: moving EFS storage calls from cURL to the TypeScript SDK**

A team has shell scripts that call the Admin API for customer-owned storage on Amazon S3, the Enterprise Frontier Safeguards (EFS, beta) feature that stores Sealed Safety Data in the team's own bucket. They are rewriting the scripts with Anthropic's TypeScript SDK.

**Before.** With cURL, the scripts set every header by hand:

```bash
-H "anthropic-version: 2026-10-21" \
-H "anthropic-beta: efs-2026-10-01" \
-H "authorization: Bearer $ANTHROPIC_AUTH_TOKEN"
```

The token has the `org:admin` scope and belongs to an account with the admin role.

**What the SDK takes over.** It sends the credential and the `anthropic-version` header itself. For External Storage requests (an External Storage is Anthropic's record of your bucket), it adds `anthropic-beta: efs-2026-10-01` as well.

**What it does not take over.** The automatic beta header stops short of workspace requests that set `inference_data_privacy`, which include attaching and detaching storage. The rewritten code passes `efs-2026-10-01` to the SDK on those calls. The `ant` CLI has the same gap, and `--beta` fills it there.

**What is new.** The cURL scripts name their credential explicitly, whereas the SDK picks one from the environment. If `ANTHROPIC_API_KEY` and `ANTHROPIC_AUTH_TOKEN` both have values, the SDK sends the API key. These requests call for the access token, so remove the key before starting the program:

```bash
unset ANTHROPIC_API_KEY
export ANTHROPIC_AUTH_TOKEN="<org:admin access token>"
```

**What stays the same.** The token is short-lived under either approach. A 401 error means that it is time to get a new one.